**Our IdP's "new application" form asks for app type, grant and redirect. What do I pick so developers can log in to self-hosted Claude Managed Agents from a terminal?**

Choose a native application, also called a "public" application, and give it these three properties:

- It has no client secret.
- It uses the authorization code grant with PKCE.
- Its redirect URI is `http://127.0.0.1/callback`.

Check the redirect URI against your provider before saving, because some need a different one. Microsoft Entra ID takes `http://localhost/callback`, and a provider that insists on a port takes a fixed-port URI such as `http://127.0.0.1:8123/callback`. In both cases developers add a matching `-listen` flag to `cma-server-admin login`. Registering this application is the administrator's job and comes first in the terminal login setup.